Following a reorganization at a shipping-container leasing firm, the org chart widget shows blank boxes where some Claude teams and one division used to be. Its stored IDs worked last month.

The widget reads the organization, role and group endpoints of Claude Platform's Compliance API. They return a 404 `not_found_error` when a path ID does not exist or no longer belongs to a tree that the calling key can read. An `org_uuid` is named in the message:

```text
The "ce86b5f3-7c16-48b3-a9f3-e1d2c4b8a0f1" organization does not exist or the requester is not authorized to access it.
```

A `role_id` gets the generic `Role not found.` and a `group_id` gets `Group not found.` Roles and groups can be deleted, and organizations can be unlinked from the parent tree. The developer verifies each ID against its list endpoint and reconciles it with recent organization, role or group activities in the Activity Feed.